# A plugin's `.mcp.json` file in Claude Desktop on 3P

`.mcp.json` is the file in which a plugin can declare remote MCP (Model Context Protocol) servers. Claude Desktop on 3P displays every server declared there as a connector. When the plugin comes from one of the organization's marketplaces, or when a user added it, Claude can use those servers in any task, chat, or Code session that loads the plugin.